**Mantle (Amazon Bedrock endpoint)**

Mantle is an Amazon Bedrock endpoint that Claude Code can use to reach Claude models. It serves those models through the native Anthropic API shape, not through the Amazon Bedrock Invoke API. Authentication carries over from a regular Bedrock setup: Claude Code uses the same AWS credentials and the same `awsAuthRefresh` configuration for Mantle as for Amazon Bedrock. IAM permissions do not carry over, because Mantle has its own actions under the `bedrock-mantle:` prefix.